A meal-kit company's support bot issues courier traces that take minutes. Its developer lets the SDK manage the server-stored conversation, and asks what happens to the "still in progress" and "finished" tool results if the history has to be sent again from the beginning.

The stored conversation is a message thread, a Messages API beta using the header `message-threads-2026-08-12`, and the SDK's thread helper is managing it. Courier traces are async tool calls. Such a call can have a running result, sent while the work is unfinished, and a late result, sent once the outcome is available.

A replay sends the full conversation in a new thread when the old one can't be continued. The helper's replay resends a running result or a late result as you sent it. Whatever the bot originally supplied for a trace is therefore what the new thread receives.